Scheduled tasks in Claude Desktop 3.6556.1 or later can run when the bootstrap server, your HTTPS configuration endpoint, is unreachable at launch, provided the device's own configuration sets a complete inference connection. Due tasks use that connection without the connectors, restrictions, and other settings that only the server sends. To keep a restriction on these runs, set it in the device's configuration too. Version 20.12914.0 or later first waits for three failed tries, about two minutes; earlier versions don't wait. The exception is a connection that differs from the server's on 20.24353.0 or later, where tasks wait for a valid server connection.